**Q: My Windows app authenticates with Zoom fine, but I can't tell whether the join itself is failing. What does a failed join look like?**

The Zoom plugin in Anthropic's anthropics/knowledge-work-plugins repository includes a troubleshooting guide for the Zoom Meeting SDK on Windows, and it lists two symptoms. The first is the `onMeetingStatusChanged()` callback firing with the status `MEETING_STATUS_FAILED`. The second is the message "Join meeting failed: [error code]", where the bracketed part holds the error code. Either one identifies a failed meeting join. The guide pairs these symptoms with a table of meeting error codes from 0 to 10, such as `MEETING_FAIL_PASSWORD_ERR` for a wrong password, so the code that you see points to a specific cause and fix.